# Handover to operations: configuring the Java service that calls Claude

This note tells the people who run our service which settings it reads. The service uses the Anthropic Java SDK and creates its client with one static call:

```java
AnthropicClient client = AnthropicOkHttpClient.fromEnv();
```

That line is the shortest route to an `AnthropicClient`, and it means the code you deploy contains no credential. Configuration comes from outside the program.

**Names that `fromEnv()` reads.** Every setting can be given as a Java system property or as an environment variable:

| Setting | Environment variable | System property |
| --- | --- | --- |
| API key | `ANTHROPIC_API_KEY` | `anthropic.apiKey` |
| Auth token | `ANTHROPIC_AUTH_TOKEN` | `anthropic.authToken` |
| Base URL | `ANTHROPIC_BASE_URL` | `anthropic.baseUrl` |

When both forms of one setting are present, the system property takes precedence over the environment variable. The base URL defaults to `https://api.anthropic.com`; the two credentials have no default.

**Passing credentials.** Use the environment variable for a key or token. A `-D` flag puts the value on the command line, which other users of the machine might be able to read.

**If the API answers 401.** The Claude API returns that status when the client has no credential, so start by confirming that one reached the process.

**Tell the developers before swapping key types.** If the new credential is a personal key or a service account key scoped to the organization, supplying it through `ANTHROPIC_API_KEY` is only part of the job. The application must also identify a workspace by sending its ID in the `anthropic-workspace-id` request header. Give the developers the workspace ID along with notice of the change.